Conversation history for a landscaping design agent on `claude-fable-5` is saved in a database column sized for two sentences per status note. On the next request, the developer rebuilds the history from those saved strings.

Both choices rest on a misreading of progress updates, the beta feature that returns Claude's notes between tool calls as `thinking` blocks. The visible text, returned with thinking `display: "updates"` and the `thinking-display-updates-2026-08-18` beta, is a summary of the note. It is normally a sentence or two, but code should not depend on that length, so the column needs room for more.

The summary is also not the whole note. Claude gets the full note when the block is sent back in a later request. The agent should therefore store the update block itself, which has its own signature, and return it in the assistant message.